Sensitive or hostile text can end up in the compacted part of a long Claude conversation as well as in ordinary messages. A developer removing a secret, injected instructions or personal data due for deletion then replaces that part with a summary of their own and deletes Claude's `thinking` and `redacted_thinking` blocks from the text's first appearance onward (all of them if `system` or `tools` held it). Relying on `"drop_block"` would leave those blocks stored. The piece of history that is deleted outright and replaced by the hand-written summary is the compaction block.